# Timeline: Anthropic's Agent Skills

Agent Skills, often shortened to Skills, are folders holding instructions, scripts, and resources that Claude loads when needed so that it performs specific tasks better.

**Before the launch.** Skills were already operating inside Claude apps, where Claude relied on them to create files such as spreadsheets and presentations.

**At the launch.** Anthropic's announcement, "Introducing Agent Skills," let users build their own skills and use them across Claude apps, Claude Code, and the API. Excel work and an organization's brand guidelines were its examples of specialized tasks.

The announcement carried customer statements. One said Skills teach Claude how to work with Box content, so that stored files can become PowerPoint presentations, Excel spreadsheets, and Word documents that follow an organization's standards. Another described an intention: "Canva plans to leverage Skills to customize agents and expand what they can do," bringing Canva deeper into agentic workflows. A third said Claude works seamlessly with Notion through Skills, with "Less prompt wrangling on complex tasks, more predictable results."

**Stated next steps.** Anthropic said it was working toward simplified skill creation workflows and enterprise-wide deployment capabilities, with the aim of making it easier for organizations to distribute skills across teams.

**December 18, 2025.** An update to the announcement reported three changes:

1. Anthropic added organization-wide management for skills.
2. It added a directory featuring partner-built skills.
3. It published Agent Skills as an open standard for cross-platform portability.